**Looping over finished batch results in .NET**

*My Claude message batch has ended, great. I've written plenty of async C#, so just tell me the idiom for walking the output and what I get on each iteration.*

It's an `await foreach` over `client.Messages.Batches.ResultsStreaming(batch.ID)`. In the Anthropic C# SDK, each item from this Message Batches API method exposes two properties you'll use: `CustomID`, the label you gave the request when creating the batch, and `Result`, the outcome of that request.

```csharp
await foreach (var item in client.Messages.Batches.ResultsStreaming(batch.ID))
{
    if (item.Result.TryPickSucceeded(out var ok))
    {
        Console.WriteLine($"{item.CustomID} succeeded");
    }
}
```

`client` is an `AnthropicClient`. You unpack `Result` through its `TryPick` methods, such as `TryPickSucceeded` above or `TryPickErrored` for failures.